Deciding what Claude may do by itself and what must wait for a user's approval was one of three setup skills planned for a live session on December 18, 2026. The other two were locating connectors inside Claude and adding one; connectors tie Claude to the email, calendar, files and chat a person already uses. Anthropic and its partner Andela put these lessons on the agenda of their webinar "Connectors: put Claude to work in the tools you use every day."